`build-zoom-meeting-sdk-app`, the Zoom Meeting SDK reference skill in the partner-built Zoom plugin for Claude, declares a list of trigger phrases in its frontmatter. Among them are these:

```yaml
triggers:
  - "embed zoom meeting"
  - "add zoom to website"
  - "meeting sdk"
  - "join meeting programmatically"
  - "meeting bot"
  - "joining meeting timeout"
  - "join meeting failed"
  - "waiting room"
  - "hide meeting password"
```

The phrases range from embedding and programmatic joins to bots, join failures, waiting rooms and hiding meeting details.